IP access lists, database users, organizations and projects each have named tools in a Claude marketplace plugin. Access lists are covered by `atlas-create-access-list` and `atlas-inspect-access-list`, and database users by `atlas-create-db-user` and `atlas-list-db-users`. At the level of organizations and projects, the entries are `atlas-list-orgs`, `atlas-list-projects` and `atlas-create-project`. All seven come with the MongoDB Atlas plugin, which lets users manage Atlas resources directly through Claude.